The link-review command at `.claude/commands/link-review.md` in anthropics/claude-cookbooks has a part titled "Specific Checks for Anthropic Content," which adds four items to its general link checks. Claude is to confirm that links to Claude documentation point to the latest versions and that API documentation links are current. It also checks that model documentation references current models, not deprecated ones, and that GitHub links use the correct repository paths.